**Do you have to retype a reply after an "already open" refusal?**

Usually not. If you reply to a stopped Claude Code background session in agent view (research preview) and the attempt is turned down because the conversation is open elsewhere, your text is delivered when the session next starts. You do need to enter it again if it began with `!` or `/`, since Claude Code doesn't hold on to those. The refusals that trigger this saving are `Can't open — this session is running in` and `This conversation is already open in another running Claude session`.